What a patch's researcher is asked is written in `${CLAUDE_PLUGIN_ROOT}/skills/claude-security/specs/patch-review-brief.md`, which the Claude Security plugin's `ci-review` skill names PATCH REVIEW BRIEF. Beside it in the same `specs` folder is the contract for patch products, `${CLAUDE_PLUGIN_ROOT}/skills/claude-security/specs/patch-spec.md`, labelled PATCH SPEC. The `ci-review` skill, which the plugin's GitHub Action runs, has these two paths filled in on invocation and says to use them exactly as given.